Batch API requests on Claude Platform accept `inference_geo` at the level of the individual request. One request in a batch can use `"us"`, which runs inference only on US-based infrastructure, while the next uses `"global"`, which allows any available geography. The parameter works on Claude 4.6 and later models. A workspace's `allowed_inference_geos` setting limits which values its requests may use.